`claude plugin validate` falls back on the directory's name when the directory you pass has neither `.claude-plugin/marketplace.json` nor `.claude-plugin/plugin.json`. Claude Code then picks component files this way:

* A directory named `skills`, `agents`, or `commands`: the files inside it.
* A directory named `.claude`: the `skills`, `agents`, and `commands` directories inside it.
* Any other directory: those same three directories under its `.claude`.

```bash
claude plugin validate .claude
```